**My colleague says web access in Claude Managed Agents is purely an environment concern: set `networking` once and ignore the toolset. True?**

No. Among the environment's `networking` choices, `limited` is the only one that restricts `web_fetch` and `web_search`. Under any other choice, that setting places no restriction on the two tools, and a bare `agent_toolset_20260401` entry has both enabled. Control them in the toolset itself by naming each in `configs` and setting `enabled: true` only for what the job needs. An agent that reads URLs and never searches looks like this:

```json
{
  "type": "agent_toolset_20260401",
  "configs": [
    { "name": "web_fetch", "enabled": true },
    { "name": "web_search", "enabled": false }
  ]
}
```

When the sites are known in advance, add them to the tool's `allowed_domains` as well.